**On-call note: a self-hosted Managed Agents session is `idle` and the work never ran**

*Applies to:* Claude Managed Agents (beta) sessions on a self-hosted environment, where a worker claims a work item for the session. Code uses the Python SDK.

*Alert pattern.* The worker claimed the item and failed it, with a memory-store mount error as a typical cause. The session now shows `idle`.

*Action.* Send `user.interrupt` to the session. The event re-queues the failed work, and the next worker claim makes another attempt.

```python
client.beta.sessions.events.send(
    session.id,
    events=[{"type": "user.interrupt"}],
)
```

*Why this looks wrong at first.* Interrupting something idle normally accomplishes nothing. A thread, meaning one agent's event stream in the session, ignores `user.interrupt` when it is idle with stop reason `end_turn` or `budget_reached`. The failed self-hosted work item is an exception to that no-op behavior. Confirm the cause before acting: if a thread stopped on `budget_reached` or simply ended its turn, the interrupt has no effect on it and will not get it moving.

*Scope check for multiagent sessions.* The event above carries no `session_thread_id`. In a session where a coordinator has delegated to subagents, that form interrupts every thread that has not been archived, and the primary thread is counted among them. Adding `session_thread_id` is what narrows an interrupt to a single thread. Do not reuse the snippet as a general nudge on a healthy session, because it would stop subagents in the middle of their work. If the agent has dynamic workflows on, a separate set of rules determines how the interrupt treats open runs and their threads.